**Q: I kicked off a job with `claude --cloud` and went to dinner. If Claude asked me something while I was away, is the whole run wasted?**

No. When Claude asks a question in a Claude Code cloud session and the session sits idle, you can still answer once you're back, and the session continues from your answer. The limit is environment expiry: you can reply up to the point where the session's cloud environment expires.

To see whether a question is waiting, open the session on claude.ai or in the Claude mobile app. Both let you check progress and interact with the session directly, even though you started it from the terminal.